**Why is my scheduled task stalling or skipping a tool?**

*"Since our Team org moved to unified Claude, a scheduled task sometimes just sits there, or finishes without using a connector I had on 'Needs approval.' What's going on?"*

That behavior is expected. "Needs approval" is now named **Always ask**. With the unified Claude experience (Chat and Cowork unified) on, scheduled tasks in the cloud may wait for approval on connector tools set to Always ask, or they may finish without using those tools.

Scheduled tasks that run on a member's computer behave the same way once Claude Desktop is up to date. Claude Code routines are the exception on the computer side. Connector policies such as Always ask are set in Organization settings > Connectors.